**Q: Which key and scope do I need to read a plugin via `GET /v1/organizations/plugins/{plugin_id}`?**

Two credential types work for the Get Plugin endpoint of the Claude Plugins API:

- An Admin API key with either the `read:plugins` scope or the `read:org_audit` scope.
- A Compliance Access Key with the `read:compliance_org_data` scope.

The second option comes with a condition: `read:compliance_org_data` is accepted only while the Compliance API is enabled. If it isn't enabled, use an Admin API key carrying one of the two scopes above. Holding the right scope doesn't lift the plan restriction, since the Plugins API is for Claude Enterprise organizations only and excludes Claude Platform (Claude Console) organizations and those with HIPAA readiness enabled.